A landscaper is chatting with Claude on her phone over lunch when Claude suggests an app that could help with her request. She wonders how much setup it takes and whether she will have to repeat it the next time she opens a new chat.

What Claude suggested is a connector, a link that gives Claude access to a service on the user's behalf. Anthropic explained in its April 23, 2026 announcement that Claude suggests relevant connectors as people work, and that these can be installed with a click on desktop or a few taps on mobile. Mobile support was in beta at that time. Once connected, the service is available in every conversation, so the landscaper installs it once and can draw on it again in later chats without reconnecting.